**Getting a PowerPoint deck in company branding from Claude**

For slides that match corporate style, describe the deck in the prompt and attach two skills to the beta Messages request. The Claude Cookbook's example (October 15, 2025, Python) asks for a title slide, a revenue chart and a slide of key achievements, and ends with an instruction to apply all brand colors, fonts and formatting standards. The two skills are an uploaded custom brand guidelines skill, identified here by `brand_skill_id`, and Anthropic's `pptx` skill.

```python
container={"skills": [
    {"type": "custom", "skill_id": brand_skill_id, "version": "latest"},
    {"type": "anthropic", "skill_id": "pptx", "version": "latest"},
]}
```